**Since Claude for PowerPoint keeps chat history in my browser, I take it my slides never leave my computer, and clearing the history erases everything?**

Neither part holds. When you sign in to Claude for PowerPoint with a Claude account and connect directly to Anthropic, the add-in sends your conversations to Anthropic. That includes the content Claude reads from your presentation and any files you attach.

Clearing chat history removes just the browser copy, and the messages and attached files that Anthropic keeps are not deleted by it. On the backend, inputs and outputs are deleted within 30 days of receipt or generation, apart from cases outlined in the privacy article "How long do you store my organization's data?"